An Agent Skill's runtime environment is not uniform across Claude products. The Skill, a package of instructions and optional scripts, gets an environment determined by the surface where it is used: claude.ai, the Claude API or Claude Code. Network access illustrates the spread, being dependent on user or admin settings on claude.ai, absent on the Claude API and full in Claude Code. Authors should plan a Skill to work within the constraints of its intended surface.